**How ultrareview PR mode gets the code**

In PR mode, where a pull request is passed as in `/code-review ultra 1234`, Claude Code's ultrareview (a research preview) has its cloud sandbox clone the pull request from `github.com` instead of uploading your working tree. The clone uses the GitHub account connected to your Claude account, so that account needs read access to the repository. This command connects your GitHub CLI login to your Claude account:

```text
/web-setup
```